**Attributing a Claude Messages request to another party**

Sometimes a call to the Claude API is made on behalf of a party other than your own organization. In that situation the request can be attributed to a user profile by passing that profile's ID as a string. For `POST /v1/messages` in the Messages API, the ID goes in a header that is optional and is called `anthropic-user-profile-id`.